Handling custom tool calls does not cover every request for approval in Claude Managed Agents (beta). An agent's built-in and MCP tools can ask for confirmation too, and a client for such an agent needs a branch that responds to them. Avoid writing that branch as a blanket yes, which would turn the `always_ask` policy into the equivalent of `always_allow`. The calls to answer are those with `evaluated_permission` set to `ask` on two event types, `agent.tool_use` and `agent.mcp_tool_use`.